`capabilities.effort` and `capabilities.thinking.types` are nested objects in the example response of the Claude API's beta Get a Model endpoint, `GET /v1/models/{model_id}`. The effort object has an overall `supported` flag plus one for each level: `low`, `medium`, `high`, `xhigh` and `max`. The thinking types object has a `supported` flag for each of `adaptive`, `between_tools`, `disabled` and `enabled`. One effort level looks like this:

```json
"xhigh": {
  "supported": true
}
```